Two hours of agentic work before returning results was the longest single run recorded for one Claude-based cyber investigation agent at the time of Anthropic's July 22, 2026 article. A typical session was much shorter, with the median at 16 minutes, although runs of an hour or more were routine. These session lengths belong to the Recon Agent, built by the AI cybersecurity platform Outtake.